An instructor named Farah generates sample inputs for a library help-desk prompt. She has been copying each value out of Claude's long reply by hand and pasting it into a dictionary.

The Claude Cookbook's Python notebook "Generate synthetic test data for your prompt template", which uses `claude-sonnet-5-5`, parses them in a loop. `variables` holds the names found in double braces in the prompt template, such as DOCUMENTS and QUESTION, and `result` is Claude's response. Each value sits in a tag named after its variable:

```python
extracted_variables = {}
for var in variables:
    var_match = re.search(f"<{var}>(.*?)</{var}>", result[result.index("<variables>") :], re.DOTALL)
    if var_match:
        extracted_variables[var] = var_match.group(1).strip()
```

The slice limits the search to the text from the `<variables>` tag onward, so anything earlier in the response is ignored. Farah ends up with `extracted_variables`, which maps each matched variable name to its trimmed value.